**Q: My team uses Google Cloud. Is there any Anthropic training on calling Claude from there, or only material for the direct API?**

Yes, there is. Claude Academy, at academy.claude.com, has a course named "Claude with Google Cloud's Vertex AI". It teaches how to access Claude through Vertex AI and how to build with it there. The opening module, "Accessing Claude with the API", includes a lesson titled "Vertex AI Setup", placed right after "Accessing the API" and before "Making a request". From that starting point the course moves on to prompt evaluation, prompt engineering, tool use, Retrieval Augmented Generation, Claude features such as prompt caching, the Model Context Protocol, and agents and workflows.